**Detecting Manual mode in a hook**

A script that wants to tell whether Claude Code is in the permission mode labeled **Manual** has to compare against `"default"`. The string `"manual"` is never sent, which means existing checks for `"default"` continue to match. The other possible values are `"plan"`, `"acceptEdits"`, `"auto"`, `"dontAsk"` and `"bypassPermissions"`. Hooks, the handlers Claude Code runs at lifecycle events, find this value in the `permission_mode` field of their JSON input, though some events don't include it.

```json
{ "permission_mode": "default" }
```